While tracing a shipment, a quality technician finds one lot number attached to two different parts. A colleague in scheduling has a similar puzzle: one production work order listed twice, with a different quantity each time.

Both cases belong to the same category in the data-consolidate skill of the Claude for Manufacturing plugin. The skill classifies every mismatch into one of eight classes, and Class 8 is "Duplicate key". A key is the value that two datasets are joined on, such as a work order or lot number. The class covers the same production work order appearing twice with different quantities, and the same lot number on two different parts.

Detection rests on one test: the key appears more than once on a side where it should be unique. Uniqueness is judged at the tab's grain, the combination of fields that identifies one row.